"Claude is here, but it has none of its tools," writes an analyst at a solar installer, minutes after a new permits channel was approved in Slack. The provisioning script turns Claude on at once and leaves granting access to a batch job that runs hours later.

That gap is the problem. In the Claude Tag API (beta, Claude Enterprise organizations only), access comes in Bundles, each a named set of access. The right order for an approved channel is to set it up with `enabled` set to `true` (`Enabled` in C# and Go) and, right after that, attach every Bundle the channel needs. Moving the attach step into the same script run means that Claude's first session in the channel has its tools.